# Worked example: installing Claude Code on a Windows laptop behind a firewall

Priya opens Command Prompt on her work laptop and runs the CMD installer for Claude Code:

```batch
curl -fsSL https://claude.ai/install.cmd -o install.cmd && install.cmd && del install.cmd
```

**First failure.** curl stops with `CRYPT_E_REVOCATION_OFFLINE (0x80092013)`. This code, like `CRYPT_E_NO_REVOCATION_CHECK (0x80092012)`, tells her that curl reached the server but the network blocked the lookup that checks whether a certificate has been revoked. Corporate firewalls often cause this.

She decides to avoid curl's revocation check. Her options are `winget install Anthropic.ClaudeCode`, which doesn't use curl at all, and the PowerShell installer, which downloads through .NET and doesn't fail when the revocation server is unreachable. She opens PowerShell and runs:

```powershell
irm https://claude.ai/install.ps1 | iex
```

**Second failure.** The script prints `Failed to download binary`. That message belongs to a group of three, with `Failed to get latest version` and `Failed to get manifest`, and each means the Windows install script stopped while fetching that item from `downloads.claude.ai`. Because she is in PowerShell, she reads the text after the first colon to find the specific error. In CMD she would have looked at the `curl` line printed above the message.

The text says `The process cannot access the file`, which indicates a locked file. She clears the Claude Code downloads folder and runs the install command again. Had the text shown a TLS or certificate error, such as `SSL/TLS secure channel` or `schannel`, she would have applied the TLS/SSL fixes before rerunning it.